**Why doesn't the compiler ask me to catch SDK errors?**

Calls such as `client.messages().create(params)` in the Anthropic Java SDK compile with no error handling at all, because the exceptions for failed requests are unchecked. Failures still happen at runtime: the connection may fail, or the Claude API may answer with an error response, among other causes. Handling them is the developer's decision. Whatever the cause, the thrown object is an instance of a subclass of `AnthropicException`.

```java
try {
    client.messages().create(params);
} catch (AnthropicException e) {
    throw new IllegalStateException("Claude API call failed", e);
}
```